A consultant who switches models during Claude Code sessions is reviewing an old conversation and cannot remember which model wrote a particular answer. He also finds the hints shown beside the waiting animation distracting.

Claude Code 1.0.112 handled both. Transcript mode began showing the model used to generate each assistant message. In that release the mode opened with Ctrl+R; version 1.0.113 moved the keybinding to Ctrl+O. For the hints, 1.0.112 added a setting to disable spinner tips:

```
spinnerTipsEnabled
```

The consultant also writes hooks, and the same release extended one kind: SessionEnd hooks gained `systemMessage` support.